Nadia supports an events team whose requests never repeat. One day they want a venue shortlist cross-checked against the calendar, and the next they want attendee numbers merged with catering notes. She has been adding a new button and a new fixed script for each request and cannot keep up.

Each of those scripts is a workflow, a predefined series of calls to Claude dedicated to one type of task. An agent, where Claude receives basic tools and plans how to use them, allows a more flexible user experience and far more flexible task completion. Claude can combine tools in unexpected ways to complete a wide variety of tasks. Nadia gives Claude her calendar lookup, venue search and attendee list as tools. The trade-off is that agents have a lower successful completion rate and are harder to test than workflows.